# Worked Example: Asking for Tesla Charts Too Early

Suppose an analyst is using the initiating-coverage skill from the equity-research plugin in Anthropic's financial-services repository. Task 1 (Company Research) and Task 2 (Financial Modeling) are finished for Tesla, and the analyst now types:

```
"Do Task 4 for Tesla"
```

Task 4 is Chart Generation, and its inputs come from four places. The Task 1 research document supports 9 charts, the Task 2 model with all 6 tabs supports 8, the Task 3 valuation tabs added to that model support 6, and external data access supports 2. Task 3 has not been run, so the skill directs Claude to stop and tell the analyst that Valuation Analysis must be completed first. Making placeholder valuation charts is prohibited, and so is skipping those charts for lack of data.

The analyst then sends a new request:

```
"Do Task 3 for Tesla"
```

For this step the skill has Claude load `references/task3-valuation.md` and value Tesla using a discounted cash flow (DCF) analysis and comparable companies, adding precedent transactions only if they are applicable.

Before the work moves on to charts, four conditions are verified. A price target must exist. The valuation must rely on multiple methods, at least DCF plus comps. The DCF sensitivity table must be complete. The comparable companies table must include its statistical summary.

When the analyst repeats the Task 4 request, one more check applies: access to external market data. Chart 01 needs historical stock prices from a provider such as Yahoo Finance or Bloomberg, and chart 34 needs historical valuation multiples. With those available and Tasks 1-3 done, chart generation can begin.